Priya is building a chat panel for an internal coding assistant. Her testers want a Stop button for the moments when the agent heads the wrong way, and they want to see which of their messages were still waiting when they pressed it.

In the TypeScript Agent SDK, the `Query` object that `query()` returns has an `interrupt()` method that interrupts the query. It is only available in streaming input mode.

```typescript
// q is the Query for a session in streaming input mode
const receipt = await q.interrupt();
if (receipt !== undefined) console.log(receipt);
```

The resolved value depends on the Claude Code CLI that runs the session. When the CLI advertises the `interrupt_receipt_v1` capability in `SDKSystemMessage.capabilities`, the promise resolves with an `SDKControlInterruptResponse` that lists the messages pending when the interrupt arrived. On CLIs before v2.1.205 it resolves `undefined`, so Priya's panel has to handle both results.